**The `anthropic-version` header (Anthropic Python SDK)**

`anthropic-version` is a request header that carries the Claude API version. The Anthropic Python SDK sends it automatically, so ordinary calls such as `client.messages.create()` need no code to set it. The value that the SDK uses is the API version for that major version of the SDK.